A highlighted name in the input field of the Claude Desktop Code tab means you have picked an entry and can now write the task behind it and send normally. The entry might be one of Claude Code's built-in commands, a skill you wrote yourself, a skill stored in the project's codebase, or a skill that came with a plugin you installed. All four kinds appear together in one place, the **Slash commands** list that `/` or the **+** button opens.